**How does a Linked billing connection end, and will Anthropic notify me when a customer disconnects?**

You won't get a notice. Anthropic doesn't inform you when a customer unlinks your app, so checking whether each customer remains linked is your job.

In Linked billing (beta, part of Claude Platform OAuth), the connection ties a customer's Claude organization to their user profile in your organization. It normally ends in one of three ways:

- The customer unlinks your app.
- An Admin in your organization unlinks that customer from the Claude Console.
- Your back end ends the connection through the API.

Some less common endings exist as well. After a connection ends, the Claude API refuses requests billed to that customer.